**Then and now: access to effective organization settings around June 30, 2026**

The Claude Compliance API endpoint that returns a linked organization's enforced settings, `GET /v1/compliance/organizations/{org_uuid}/settings`, changed its scope requirement. A scope is a permission carried by a Compliance Access Key.

| | Before June 30, 2026 | Now |
|---|---|---|
| Required scope | `read:compliance_org_settings` | `read:compliance_org_data` |
| Key holding only `read:compliance_org_settings` | Had the required scope | Gets 403 Forbidden |

The older scope was retired. It cannot be selected or granted when a key is created, and it grants no access. Any key without `read:compliance_org_data` receives 403 Forbidden, and for a key left with only the retired scope the fix is a new Compliance Access Key created with `read:compliance_org_data`.

Retirement did not hide the old keys. Those that hold only the retired scope remain in the response's `api_keys` list so that they can be audited and cleaned up. Each entry there has a `type` of `compliance_api_key`, an `id` like `apikey_01Hx7k2mP9nQ4rS6tU8vW0xY`, a `name`, its `scopes`, an `is_active` flag, `created_at` and `expires_at` timestamps, and `created_by_id`, which holds the creating user's ID or `null`. The `scopes` field is the one to read when hunting for leftovers. Deactivated keys are listed as well, with `is_active: false`, which lets you review earlier access. No entry ever includes the secret value.

The right scope is one of two requirements. The endpoint is also enabled per parent organization, separately from the rest of the Compliance API. A parent organization without that access gets 404 Not Found. If a replacement key has `read:compliance_org_data` and every settings request returns 404, contact your Anthropic representative.